Kenji, a security architect at a software company, has a long list of proposed defenses for the firm's AI agents and wants one consistent way to judge each of them.

Anthropic's guide on Zero Trust for AI agents proposes a design test called "impossible, not tedious." For any control in the guide, the evaluator asks a single question: "does this make the attack impossible, or just tedious?"

The question matters because, according to the guide, mitigations whose value comes from friction rather than a hard barrier degrade significantly against an adversary that can grind through tedious steps at scale. The guide states that this test informs every tier recommendation it makes. Kenji can go down his list and mark each defense as one that blocks the attack outright or one that only adds effort to it.